**What counts as an "Impact" reason versus a "Business" reason to escalate in the customer-escalation skill?**

These are two of the six trigger categories in the customer-escalation skill, part of Anthropic's customer-support plugin. Impact triggers describe the reach or danger of the problem: multiple customers are affected, a production system is down, data integrity is at risk, or there is a security concern. Business triggers describe the state of the customer relationship: a high-value customer is at risk, a breach of the SLA (service level agreement) is imminent or has already occurred, or the customer is requesting executive involvement.